Patterns across failures are where a human's attention should go during an agent-driven code migration. A single compiler error or failed test can be left to the automated loop, where fixer agents work through such items. Anthropic lists this division of labor among the practices that held up across every project in its July 2026 guide to code migrations with Claude Code, under the heading "Don't focus on individual failures."